**`claude_code_key_creator_not_member` and `organization_on_hold`**

`claude_code_key_creator_not_member` and `organization_on_hold` are the two error codes listed for List Skill Versions, the Claude API's beta endpoint `GET /v1/skills/{skill_id}/versions`. Both come with HTTP status 400, and the code is the value of `error.details.error_code` in the response body. They are in addition to the general HTTP errors, which any method can return.